The 10x Genomics integration, which brings single cell and spatial genomics analysis into conversations with Claude, is delivered as a desktop extension in the Claude Desktop App. It depends on Claude's ability to use local connectors through a desktop extension. For that reason, anyone who wants the integration has to download the Claude Desktop App, where the extension is then installed.